**Verification skills in Claude Code**

A skill in Claude Code is a folder with a file named SKILL.md inside it. That file has three parts: a name, a description that triggers the skill, and the procedure to carry out. Skills automate repeated work, and the one recommended to build first is a verification skill, which checks the work that Claude has just done.

The reason for starting there lies in how checking usually happens. A developer asks Claude to refactor a module, Claude finishes, and the developer then has to remember to ask for a test run or to read the diff personally. The safety of the codebase rests on that person's memory, and a single skipped check is enough to let bad code through.

A verification skill removes the dependency on memory. When Claude completes a change such as a refactor, the change matches the skill's description, and the skill fires on its own. The developer types no extra request. Once triggered, the skill walks through the same steps every time:

1. It runs the test suite.
2. It reads the diff.
3. It checks that no test was weakened just to make things pass.
4. It reports pass or fail and attaches the evidence.

The parts of SKILL.md divide the work between them. The description determines when the skill starts, so it describes the kind of change that needs checking. The procedure determines what happens afterwards, so the four steps above are written there.